# Troubleshooting `/bug` in Claude Code

The `/bug [report]` command, alias `/share`, reports a bug or shares your conversation. You select how much session history to include, and nothing is sent until you confirm on a consent screen. Its behavior depends on your connection, interface, and version.

**Symptom: the report did not reach Anthropic.**
Claude Code sends the report to Anthropic when you are signed in to Anthropic on a first-party connection. On a third-party provider, or without Anthropic credentials, it writes a local archive instead. Look in this directory and forward the archive yourself:

```
~/.claude/feedback-bundles/
```

**Symptom: a different dialog appears in VS Code.**
This is expected. In the Claude Code VS Code extension, `/bug` opens the extension's own feedback dialog in place of the usual report flow. That behavior requires Claude Code v2.1.229 or later.

**Symptom: nothing happens when you run `/bug` during a response.**
From v2.1.232, running `/bug` while Claude is responding opens the dialog immediately. Before v2.1.232, Claude Code queued the command until the turn finished. On such a version, wait for the turn to end and the command will run.

**Symptom: `/bug` or `/share` acts like `/feedback`.**
Before v2.1.212, both names were aliases of `/feedback`, so an installation that old treats all three as the same command.

A typical report, with the description passed as the argument, looks like this:

```
/bug directory suggestions stopped appearing after I typed a partial path
```